**Q: I want my MCP tool to ask "are you sure?" without building any UI. I heard that's possible but that I need to check the client supports it first. True?**

True on both counts. The feature is elicitation, which lets a Model Context Protocol (MCP) tool have the user confirm, pick an option or fill a short form with zero UI code and no extra packages. The server sends a flat JSON schema and the host renders a native form.

Anthropic's `build-mcp-server` skill (version 0.1.0) warns that host support is new: Claude Code shipped it in v2.1.76, and Desktop is unconfirmed. The SDK throws if the client doesn't advertise the capability, so always check `clientCapabilities.elicitation` first and have a fallback. The canonical pattern is in the skill's `references/elicitation.md`.